Sixteen EVM platforms are supported for checking TRES Finance wallet balances against DeBank from Claude Code. In alphabetical order they are Arbitrum, Avalanche, Base, Berachain, Binance, Celo, Ethereum, Fantom, Gnosis Chain, HyperEVM, Linea, Optimism, Polygon, Scroll, Sonic and zkSync. The list belongs to the TRES Finance plugin's skill `tres-asset-balance-validation`.